**We allowlist outbound traffic by IP. Can I just add Anthropic's addresses for the Agent Proxy VM and be done?**

That covers only one path. If the VM running Claude Code's self-hosted Agent Proxy (public beta) has an outbound allowlist, the list has to include every one of the proxy's outbound paths, such as the hosts and ports your sessions call, DNS, and the OS update mirrors.

Two destinations need specific handling. The Anthropic API requires a direct route, and you allow it using the API's inbound addresses. For `claude.ai` and `downloads.claude.ai`, use a firewall that matches host names. The proxy's own Claude Code is installed and updated from those two hosts, so they belong on the list.